Erasing Claude Desktop usage counts and Claude Code settings download records that Anthropic has already stored takes more than turning reporting off, since that only hides the counts. One trace remains even after a real deletion: Anthropic retains a record of the request, listing the organization's ID, the account ID of the administrator, and the time. To make the request, an administrator opens **Organization settings > Desktop 3P > Telemetry & updates** in the Enterprise Admin Console, clicks **Delete** beside **Stored usage data**, and follows with **Delete usage data**.